**My worry is that the single-agent-loop skill will just run off, rewrite everything and burn through API spend without asking. Doesn't it run start to finish on its own?**

It doesn't. The single-agent-loop skill in Anthropic's single agent loop kit stops at the same points every time: after the audit, before any paid run, after the baseline (the score of today's system), and after each change. Each stop is a short check-in that tells you what it found and what it recommends, and asks you one question. When the stop comes before a paid run, the check-in also includes a token estimate.